A new graduate student in neuroscience opens Claude on her first free evening, a folder of drafts and recordings ready, and realizes she has not thought about what she wants from it or which files to hand over. AI Fluency for Scientists, a Claude Academy course in beta, puts that thinking first. Its opening section, Lay the groundwork, advises that before giving an AI their work, scientists develop a plan for how they will collaborate with it and decide what data they feel comfortable sharing with it. By the end of that section she will understand different approaches for collaborating with AI and will have her own rules for what to share. The plan and the rules come first, and the folder comes after.